Requests for one architecture firm are being turned away, while every other client of a specification-writing tool gets answers from the same workspace. The developer on call is puzzled, since the company finished its own setup with Anthropic long ago.

The workspace has Enterprise Frontier Safeguards (EFS) on, and EFS approval is given to each customer's user profile, the record the platform creates for that customer. Onboarding is how the platform asks Anthropic for that approval. Until it is granted, Anthropic can refuse the customer's requests in a workspace with EFS on.

The developer retrieves the firm's profile with `GET /v1/user_profiles/{id}` and reads `programs.efs.status`. If it is `pending`, the firm's requests stay out of that workspace. Onboarding continues once the status is `active` and the `storage` and `human_review_exemption` features are `active` as well.